**Q: I remember a "max" effort level in Claude Code, then it vanished in March 2026 and little circles appeared. What changed?**

Claude Code 2.1.72 (March 10, 2026) simplified effort levels to three, low, medium, and high, and removed max. That release introduced the symbols ○ ◐ ● for the levels and replaced the persistent icon with a brief notification. To reset to the default, it gave this command:

```
/effort auto
```

A day later, Claude Code 2.1.73 (March 11, 2026) improved `/effort` to work while Claude is responding, matching how `/model` behaves. After that change, there was no need to wait for a response to finish before running the command.